Tool updates for Claude Fable 5.2 come in three parts when a Messages API application starts from Claude Opus 4.1 or earlier. First, move the text editor, code execution and computer use tools to their latest versions. Second, give the text editor this name, and delete any code that uses its `undo_edit` command:

```json
"name": "str_replace_based_edit_tool"
```

Third, find each place where your code matches a tool call's string parameters exactly, and make the match allow for trailing newlines.